**Removing a member's plugin is allowed; editing it is not**

An administrator in a Claude Enterprise organization can delete a plugin that a member owns through the Plugins API. Uploading to that plugin or to the member's personal marketplace, switching the version it serves, or setting the default for it is refused with `403`. Expect the same `403` from a key that does not hold the scope an endpoint requires. Leaving out `x-api-key`, or sending a key the API does not know, yields `401` instead.